Lucía, a new recruiter, connects her Claude account in Slack without trouble and sends Claude a direct message (DM) about a job posting due today. Claude's reply begins: "Your Claude account is connected, but it doesn't have access in this organization yet, usually because it needs a seat that includes Claude Code."

This Claude Tag message means that her seat doesn't qualify for one-to-one DMs. Qualifying takes either a seat that includes Claude Code or, on the Enterprise plan, Cowork access on a **Standard** seat or a usage-based **Chat** seat. Lucía asks her admin, the person who manages the organization's Claude account at claude.ai, about her seat assignment. Once a qualifying seat is added, she mentions Claude in the DM again and it picks the request back up. For today's deadline she mentions `@Claude` in a channel, which doesn't depend on seat type and keeps working.